A solutions architect at a law department notices that renewal alerts sometimes raise wider questions. One contract needs a check after signing, and the same departure from standard terms keeps turning up at renewal time. He considers having the renewal agent call other agents directly.

The Renewal Watcher template in Anthropic's anthropics/claude-for-legal repository handles this through handoffs. A `handoff_request`, the message the agent emits for onward routing, can go to Slack delivery, and it can also route into two related agents. It goes to `deal-debrief` when a post-signature deviation check is needed, and to `playbook-monitor` when renewal-time deviations accumulate into a pattern. Direct calls are not part of the design: named agents never call each other, and routing is the orchestrator's job. His two cases map to those two destinations, with the orchestrator doing the routing.